**Our team runs everything out of one big spreadsheet, and it's getting unwieldy. Someone told me Claude's Macaly Cloud plugin can turn that into an app we all use. Is that true?**

Yes. Turning a spreadsheet into a web app that a team uses together is one of the uses listed for Macaly Cloud, and the same goes for a business process. The plugin's listing even gives the wording of a request you could send to Claude: "Turn this spreadsheet into a shared app for my team." Claude can create the app, save its data in a database, and publish it at a URL you can share with your teammates.